"Engineering lead" is a coordinator pattern for Claude Managed Agents (beta), built with the Python SDK on `claude-opus-5-6`. Its roster holds a reviewer, a test writer pinned at version 4 and itself, and its workflow runs use the reviewer. Inline (self-defined) agents are disabled for both. Amazon Bedrock does not take this `multiagent` type.

```python
orchestrator = client.beta.agents.create(
    name="Engineering lead",
    model="claude-opus-5-6",
    system="You coordinate engineering work. Delegate code review to the reviewer and test writing to the test agent. For a change across many files, start a workflow run that reviews them in parallel.",
    tools=[{"type": "agent_toolset_20260401",
            "default_config": {"permission_policy": {"type": "auto"}},
            "configs": [{"name": n, "enabled": False} for n in ("web_fetch", "web_search")]}],
    multiagent={
        "type": "multiagent_20261001",
        "subagents": {
            "type": "enabled",
            "predefined_agents": [
                reviewer.id,
                {"type": "agent", "id": test_writer.id, "version": 4},
                {"type": "self"},
            ],
            "inline_agents": {"type": "disabled"},
        },
        "workflows": {"type": "enabled", "predefined_agents": [reviewer.id],
                      "inline_agents": {"type": "disabled"}},
    },
)
```